An automated website-testing agent pays to store nearly its whole transcript on each Claude API call. The engineer is about to build payload logging and wonders whether a quicker check should come first.

When `cache_creation_input_tokens` (tokens written to the prompt cache) sits near the full conversation size on every request, one explanation is that the prefix is being rewritten upstream of the cache breakpoint. Payload diffing or cache diagnostics finds that. Two other causes show nothing in either tool, so the engineer should rule them out first:

1. **The model.** With thinking enabled on a model that strips prior-turn thinking blocks, the invalidation is server-side.
2. **The turn shape.** A single turn that appends more than 20 positions pushes the previous cache entry out of the 20-block lookback window. Parallel tool-call runs collapse to one position.

If neither applies, the diff is the next step.